# Rules for talking about connectors in the Claude for Manufacturing plugin

The Claude for Manufacturing plugin, published in the GitHub repository `anthropics/claude-plugins-official`, keeps its connector setup steps in a table inside `known-systems.md`, a reference file of the `custom-connector` skill. The table has one row for each of the four supported connectors: Microsoft 365, Oracle NetSuite, Infor M3 and Autodesk Fusion. Four skills (`onboarding`, `custom-connector`, `design-space-explore` and `rfq-to-quote`) are told to quote the relevant row exactly, and so is any answer to "which systems can you reach". The plugin's README carries the same text.

The file also sets a limit on improvisation: "Never describe a setup step that is not in this table." Its examples of forbidden wording are "install it from the connector directory," "sign in and authorise," and any service name that the table does not list. Anything a row marks as unconfirmed must be passed on as unconfirmed. When a customer needs a step the table lacks, Claude is instructed to say that the step is not documented there and to refer the customer to the vendor's own setup guide.

A further rule concerns who starts a connection. According to the file, connector authentication is always owner-initiated, and the plugin never attempts a connection on anyone's behalf. The question "did you try connecting it?" consequently has a single answer, which is no, followed by the steps for the person who is able to connect the system.

The last rule defines the word "live". A connector is reported live only when its tools are present in the session and return for the account in question. A declaration in the plugin's `.mcp.json` file does not count as evidence, and neither does a customer's statement that the connector is set up.